Detecting the language of a conversation and classifying the behaviors in it were separate tasks in Anthropic's February 2026 study of AI collaboration skills on Claude.ai. Language detection went to Claude Haiku 3.5, while the model behind behavioral classification was Claude Sonnet 4. The study that divided the work between these two models was the AI Fluency Index, which tracked 11 observable behavioral indicators.